Close Day 3 (T+3) in the month-end checklist of the `close-management` skill, from Anthropic's finance plugin, has six tasks. All balance sheet reconciliations are completed, and any adjusting journal entries identified during reconciliation are posted. Intercompany reconciliation and elimination entries are completed. The preliminary trial balance and income statement are run, a preliminary flux analysis (an analysis of variances) is performed on the income statement, and material variances are investigated and resolved.